**Q: For billing, I add up `usage` from each stream-json result. My colleague says to use `modelUsage`. Who's right?**

Your colleague. Version 0.3.223 of the Claude Agent SDK for TypeScript documented the difference on stream-json results:

- `usage` is main-loop-only and per-turn.
- `modelUsage` is cumulative, covers all query-pipeline calls, and is the field for cost accounting.

Summing `usage` counts only the main loop and misses the other query-pipeline calls. When you switch, change the arithmetic too. Because `modelUsage` is cumulative, adding it up across results would count earlier calls more than once. `usage` remains the field for seeing what the main loop consumed in a single turn.